Dreading the job of configuring forty Slack channels one by one, an engineering director asks whether he can set a default and make an exception only for the data team. Claude Tag, which runs Claude in Slack, works that way. Its admin settings mostly apply per scope, meaning a channel, a workspace, or the whole organization. A scope without its own setting inherits from its parent, and a channel's setting overrides its workspace's.

At `claude.ai/admin-settings/claude-tag`, the default goes on the workspace's page under **Claude's access > Channels**, and the thirty-nine untouched channels inherit it. The data team's channel gets its own values on its own page, and those win there. Two channels can therefore run with different connectors, models, and instructions. Most of these controls need an Owner or, on the Enterprise plan, the **Claude Tag Admin** permission.